The bash tool can't be used for async calls on the Claude Messages API, and neither can other Anthropic-schema client tools such as the text editor, memory or computer use tool. A call to one of them can't be answered with a `tool_result` whose `status` is `"running"`. An agent that runs slow commands this way needs a custom tool for those commands, defined in the request's `tools`. Calls to that custom tool can then get a running result first and the final result later.